`failIfUnavailable` and `allowUnsandboxedCommands`, both under `sandbox` in Claude Code managed settings (the configuration an administrator deploys), together turn the shell-command sandbox into a precondition. With the values below, Claude Code refuses to start on an engineer's machine when the platform is unsupported or a sandbox dependency is missing. If the sandbox fails later, it refuses each sandboxed command. A command that fails inside the sandbox can't be retried outside it.

```json
{
  "sandbox": {
    "enabled": true,
    "failIfUnavailable": true,
    "allowUnsandboxedCommands": false
  }
}
```